Checking terminology and brand voice in localization work means consulting reference material. For teams on the Smartling translation management platform, that material includes glossaries, style guides, translation memory and linguistic packages. All four can be looked up from inside an AI assistant through the Smartling MCP server, according to that plugin's listing in the Claude marketplace.